Combining Agent Skills in one Claude Messages API request fits tasks that span document types or domains. Typical pairings are Excel data analysis with a PowerPoint presentation, a Word report with export to PDF, and custom domain logic with document generation. Leave out any Skill that the task won't use, since unused Skills impact performance. This Python `container` value pairs the pre-built Excel Skill with a custom one:

```python
container = {
    "skills": [
        {"type": "anthropic", "skill_id": "xlsx", "version": "latest"},
        {"type": "custom", "skill_id": "skill_01AbCdEfGhIjKlMnOpQrStUv", "version": "latest"},
    ]
}
```